**Q: Found `perf_fields` in `_state.json` after running `/claude-api build-eval`. What is it?**

That field holds the side-channel metrics you picked for the eval. Side-channel metrics are per-case measurements other than output quality: output length, tool-call count, refusals, hitting `max_tokens`, format adherence, cost and latency. When the `/claude-api build-eval` workflow reaches the grading step, it offers that menu and asks which ones matter for your Claude app's flow.

Your picks become `perf_fields`, and they show up as columns in two places: the report (full viewer) and hillclimb's status table, which you see if you later hill-climb, that is, iterate on the app against the eval. Metrics you didn't pick aren't shown. The selection governs display only; the runner records `model` and `usage` on every case either way.